A teacher's own edits are meant to survive when Claude revises lesson materials. Text in a Claude Doc that no longer matches what Claude wrote is taken as a person's change and stays untouched, unless the request concerns that very part. For the Design canvas, recreating it is ruled out: Claude reads every affected artboard, meaning a single printed page, preserves what the teacher altered and makes only the requested change. The update to the content file `differentiation.json` comes before all of this. These revision rules are in the `k12-lesson-differentiation` skill of anthropics/k12-teacher-skills.